The Brightcove MCP server, which connects Claude to a Brightcove video account, supports three actions on five kinds of items: users can search, create and update videos, playlists, folders, labels and custom fields. The same server lets them start ingests and monitor them, and manage captions, audio tracks and metadata. All of this is done from Claude in plain language.